Amara administers Claude for Education at her university but has no login for the Canvas admin pages. Before booking time with the LMS team, she wants to send one message asking for everything she will need to finish connecting Claude to Canvas LMS.

The connection is the Claude LTI, an LTI 1.3 integration. When Amara goes to Organization settings > Connectors, finds Canvas and clicks "Enable," a settings modal requires three values:

1. **Canvas Domain**
2. **Client ID**
3. **Deployment ID**

The Client ID and Deployment ID are both looked up in the Canvas admin area, so her message asks for them along with the domain. With the three fields filled in, she clicks "Save Changes," and the integration should then show as enabled.